Hannah manages software for a marketing agency. She has asked staff in two emails to switch off the editable project board that shows up in their Claude chats, and some people keep switching it back on.

The board is the app of an interactive connector, a connector that displays a service's own app within a Claude conversation. On Team and Enterprise plans, an Owner can block the tool that opens such an app for everyone in the organization. The restriction applies to every member who uses the connector, and individual users can't override it.

If Hannah is an Owner, she goes to **Organization settings > Connectors**, selects the connector, finds its tool permissions, and selects **Blocked** for each interactive tool. Staff should hear beforehand that requests which used to open the board may get no answer. The connector's other tools keep working.